**Q: I set `CLAUDE_STREAM_IDLE_TIMEOUT_MS` to one minute so Claude Code would drop dead streams faster, and it still waits much longer. Is it broken?**

It is working as designed: Claude Code raises any value below 5 minutes to 5 minutes. The variable sets the timeout of both streaming watchdogs, the event-level one that aborts when no response events parse and the byte-level one that aborts when no bytes arrive. For the byte-level watchdog, the value is also capped at 30 minutes.

On Claude Code v2.1.328 or later, a value above 5 minutes lengthens a third timer as well, the body idle timeout, up to 30 minutes. This example sets 10 minutes before launch:

```bash
export CLAUDE_STREAM_IDLE_TIMEOUT_MS=600000
```